Absolute pixel coordinates go in and a magnified crop comes out, enlarged to fill the model's image budget (its limit on image size and visual tokens). Claude chooses the region by issuing this call:

```
zoom(x1, y1, x2, y2)
```

The cropping itself happens in code that the developer writes, working from the full-resolution original image. In the Claude Cookbook's Python notebook that code is `handle_zoom()`, the implementation behind the self-contained zoom tool.